An infrastructure administrator, Leila, runs an outbound proxy that strips any request header not on its allow list. A development team asks her to let their skill downloads through, so she needs to know which Anthropic-specific headers those requests can carry.

For the Claude API's Download Skill Version Content endpoint (beta), `GET /v1/skills/{skill_id}/versions/{version}/content`, which returns a skill version as a zip archive, three headers are listed, and all three are optional:

- `anthropic-version`, a string
- `anthropic-beta`, an array of AnthropicBeta values
- `anthropic-workspace-id`, a string

Leila adds these three names to the allow list. Authentication headers are a separate matter, so she also permits `Authorization`, which the team's requests to `api.anthropic.com` use to send the API key as a Bearer token.